# Guessing import paths from editor autocomplete

A piano-tuning service is writing a Python agent in which Claude checks parts listings in a browser. The developer knows the class names but keeps guessing which package each one comes from.

A driver for the browser toolset in Anthropic's Python SDK (beta) draws on three modules. `ToolError`, which a URL policy raises to refuse an address, is in `anthropic.tools`. The base class and its result, state and context types are in `anthropic.tools.browser`. The input types for members, the driver's action methods, are in `anthropic.types.beta`:

```python
from anthropic import Anthropic
from anthropic.tools import ToolError
from anthropic.tools.browser import (
    BetaAbstractBrowserToolset20260801,
    BetaBrowserNavigateResult,
    BetaBrowserState,
    BetaScreenshotResult,
    BetaToolsetCallContext,
    BetaURLContext,
)
from anthropic.types.beta import (
    BetaBrowserLeftClickInput,
    BetaBrowserNavigateInput,
    BetaBrowserScreenshotInput,
    BetaBrowserStateTabEntryParam,
)
```

One pair is split across modules: `BetaBrowserState` comes from `anthropic.tools.browser`, while the tab entries inside it, `BetaBrowserStateTabEntryParam`, come from `anthropic.types.beta`.